While drafting an incident runbook, an engineer at a property-management messaging service needs a rule for which landlords to notify when storage breaks. The service has clients on both a US and an EU endpoint, and the draft assumes each landlord has separate storage.

Under Enterprise Frontier Safeguards (EFS), in beta (Preview on Google Cloud), user profiles are per customer but storage is shared. On Claude Models on Google Cloud (Google managed), all end customers in the platform's project share that project's bucket and encryption key for each region. If a bucket or key becomes unavailable, every end customer who uses it is affected, and no one else is.

For a US bucket failure, the runbook lists all landlords who use that bucket. One key can serve several regions, so a key failure covers landlords in each region it serves.